`User-Agent` is the HTTP header through which an integration names itself when calling the Usage and Cost Analytics API, a beta API on Claude Platform. Developers building an integration should set it, as doing so helps Anthropic understand usage patterns. The sample value combines an application name, a version and a URL in parentheses:

```text
User-Agent: YourApp/1.0.0 (https://yourapp.com)
```